Priya maintains a desktop chat client that speaks the Model Context Protocol (MCP). Her client can forward a server's tool definitions to a model, but she never implemented pulling extra context into a server's model request, and she wants to advertise only what works.

MCP proposal SEP-1577, Sampling With Tools (created 2025-09-30), added two optional objects under `ClientCapabilities.sampling`. Sampling is how a server requests model output through the client, using `sampling/createMessage`.

```typescript
interface ClientCapabilities {
  sampling?: {
    context?: object;
    tools?: object;
  };
}
```

Declaring `tools` allows the `tools` and `toolChoice` params in `CreateMessageRequest.params`. Declaring `context` allows `includeContext` values other than `"none"`. Priya declares `tools` and omits `context`.

SEP-1577 has Final status and is kept as a historical record, so she confirms the requirements against the current MCP specification and its changelog.